**Client identification in the MCP Inspector**

During its OAuth flow, the MCP Inspector identifies itself to the authorization server through whichever of four mechanisms is configured:

- dynamic client registration
- a pre-registered static client, set with `--client-id` / `--client-secret`
- a Client ID Metadata Document, set with `--client-metadata-url`
- an enterprise-managed identity provider (IdP)

This step comes after the Inspector has discovered the authorization server and before it opens the browser for sign-in.